Yoti and Persona, the providers behind age verification for Claude, delete the material a user submits once the check is finished. After the user's age is checked, the provider deletes the selfie, the document images and any biometric information. This is one of the ways data is protected when a user of Anthropic's consumer product confirms being 18 or over.